**Planning work around a retirement date**

When a Claude model is scheduled for retirement, everything built on it keeps pointing at it, and failures begin once the model is retired. This applies to agents, their advisor models, agents listed by other agents, sessions already created, and scheduled deployments. Nothing in Claude Managed Agents (beta) swaps in a newer model on your behalf, so the migration belongs on your own schedule. The date to finish by is published on the Model deprecations page.